**Since the cropping for the Claude Cookbook zoom tool runs in my own code, I figured the extra accuracy is basically free. Right?**

No, you pay for it in tokens. Your `handle_zoom()` function does the cropping and magnifying, but each zoom call re-sends the conversation to Claude along with a magnified crop. Claude can zoom several times before answering, and every round adds to the total. On Surge AI's Chartography chart-reading benchmark, `claude-fable-5` rose from 29% to 73% accuracy with the tool (measured 2026-07-18), while its mean cost per question at public API prices went from 0.08 to 0.95 (a 30-question usage sample on 2026-07-19, judge excluded, with prompt caching on the zoom runs).